A slide for a puzzle-toy company's all-hands claims that, with its own encryption key on Claude Enterprise, "nothing lands outside the key." The developer asked to fact-check it looks at lookups first.

Customer-managed encryption keys (CMEK) encrypt an organization's Claude data under its key, but some searches send the typed terms in the request URL, so the terms might be recorded in logs outside that key. Examples include search boxes that look up projects, artifacts, or members by name, on the web and in the apps, and chat search in Claude for iOS earlier than 1.260916 and Claude for Android earlier than 1.261123. Updating those apps keeps chat search terms out of the URL.

She adds a second caveat: Anthropic can preserve specific records in three narrow cases, and those records are encrypted with Anthropic's key.